**What do you read first in a clean preserved-thinking replay on the Claude API? I usually go straight to the break count.**

Read the number of replayed thinking blocks first, and do it on every run, not only the initial one. Preserved thinking (Claude Fable 5.1, Opus 5.5+, Sonnet 5.5+ and others) binds each `thinking` block to the conversation that produced it, and a replay with `drop_block` reports the blocks that lost that match after an edit. When the report comes back clean, the test slice is the first suspect and the harness the second. If the captured requests send no thinking back, the check never had anything to compare, and the clean result is empty. Once the replayed count shows thinking on most turns, the break count becomes worth reading.